**Showing a transcript note that Claude doesn't see**

A Claude Code mod may want to tell the person at the keyboard something, for example that a tool has finished, without adding anything for Claude to read. A dim line in the transcript serves this purpose, and a JavaScript hook writes one by calling `$.ui.log` on the mods API object `$`.

```javascript
on('tool.call', async ($, e, next) => {
  const result = await next(e)
  $.ui.log(e.tool + ' finished')
  return result
})
```